# Session review: four Claude Code errors and the responses they needed

These are review notes on a Claude Code session in which a developer investigated pull requests in the repository `my-org/my-repo` on the host `ghe.example.com`.

**1. The `gh api` call.** Claude Code showed `GH_REPO names a host other than github.com`. The command needed two changes: a `--hostname <host>` option, and real names in place of its `{owner}` and `{repo}` placeholders. The developer should ask Claude for this form:

```bash
gh api --hostname ghe.example.com repos/my-org/my-repo/pulls
```

For the sibling message, `GH_HOST names a host other than github.com`, the fix is the `--hostname` option alone.

**2. The log file.** The developer named a log with an `@` mention, the prompt syntax that points Claude Code to a file, and saw `not read: too large`. The correct follow-up is to ask Claude to read that file by its path.

**3. The search.** A search for a function name returned `The search failed, so this is not a "no matches" result: matches may exist`. The developer concluded that the function was unused. That conclusion has no support, because the search failed and matches may still be in the code.

**4. The repeated tool failure.** Late in the session, `Claude couldn't use a tool in its working folder` came up several times. When this message, `Claude can't use tools in its working folder` or `can't be verified and was not run` keeps happening, start a new session in the place that the message suggests.